**Browser and broker flows in Workforce Identity sign-in**

When Claude Desktop on 3P reaches Vertex AI through Workforce Identity, users authenticate at their organization's identity provider (IdP). The enum key `inferenceVertexWorkforceAuthFlow`, labeled "Workforce Identity sign-in flow" and available since 1.25927.0, selects how that sign-in runs. It has two values, `browser` and `broker`.

The default, `browser`, uses the system browser and a redirect to a loopback address, which has to be registered with the IdP as `http://127.0.0.1:<port>/callback`. For Microsoft Entra the registration omits the port: `http://127.0.0.1/callback`. Two attributes of the `inferenceVertexWorkforceOidc` object shape this address. The integer `redirectPort` fixes the port, and a free port is used each time when it is absent. Entra ID accepts any loopback port, so the attribute stays unset there, whereas a provider such as Okta demands an exact match and needs it set. The enum `redirectHost` is either `127.0.0.1` or `localhost`. The second value is appropriate only if the IdP's registered redirect URI specifies it, in which case the URI reads `http://localhost:<port>/callback`.

The other value, `broker`, hands sign-in to the operating system's Microsoft Entra broker: Web Account Manager on Windows, Company Portal on macOS. It can satisfy Conditional Access device and token-protection policies. It does not work on Linux, and it requires Microsoft Entra ID. The `issuer` in `inferenceVertexWorkforceOidc` must be `https://login.microsoftonline.com/{tenant-id}/v2.0`, and the redirect URIs listed under "Register the Entra ID application" have to be added to the app registration.